**Q: One of our pipelines uses `claude-fable-5-1` and another uses `claude-mythos-5-2`. Can both add a response schema, or does support differ between those families?**

Both can. Sending a JSON schema that Claude's response then follows is the structured outputs feature of Claude Platform, and it covers the same three numbered versions in each family: 5, 5-1 and 5-2.

For Claude Fable, the supported IDs are `claude-fable-5`, `claude-fable-5-1` and `claude-fable-5-2`. For Claude Mythos, they are `claude-mythos-5`, `claude-mythos-5-1` and `claude-mythos-5-2`. The one difference is an extra Mythos entry: `claude-mythos-preview` is supported as well, which makes three Fable models and four Mythos models.